**`user.define_outcome` and its rubric**

`user.define_outcome` starts a Claude Managed Agents session by stating a result to reach, accompanied by a rubric of gradeable criteria such as "a CSV with a numeric `price` column per SKU." The harness grades the agent's work against that rubric and keeps iterating until it passes. This is the default kickoff whenever the job is one deliverable. The only other kickoff is `user.message`, and a session uses one of the two, never both.